**Q: If I delete the `max_jwt_lifetime_seconds` line from my `anthropic_federation_issuer` block, it goes back to 3600, doesn't it?**

No. Removing that argument from the configuration keeps the current value, so the issuer retains the maximum token lifetime it already has.

In the Anthropic Terraform provider, three optional arguments of this resource, which registers an external OIDC identity provider, behave this way: `max_jwt_lifetime_seconds` (the largest allowed spread from `iat` to `exp`, default 3600), `check_jti` (single-use replay protection, default true) and `jwks` (how signing keys are obtained, default OIDC discovery). Deleting any of them from the block does not restore its default. To return to 3600, write `max_jwt_lifetime_seconds = 3600` in the configuration.